Only one Claude API can be counted on for tracing no matter which listed platform serves it or which model answers. Whether requests go through Microsoft Foundry, Amazon Bedrock, Amazon Bedrock (bedrock-runtime), Claude Platform on AWS, the Claude API, or either version of Claude Models on Google Cloud (Anthropic managed or Google managed), its status under OpenTelemetry, the vendor-neutral tracing standard, is Available for all models. That API is the Messages API. Managed Agents does not share this seven-platform reach.